A high-school robotics coach is configuring the Claude Code Discord plugin from Anthropic's claude-plugins-official repository. The commands ask for long numbers for people and channels, and she sees only names in Discord.

Those numbers are snowflakes, Discord's permanent numeric IDs. To copy them, she first opens **User Settings → Advanced** and enables **Developer Mode**. After that, right-clicking any user offers **Copy User ID**, and right-clicking a channel offers **Copy Channel ID**. Her own ID comes from right-clicking her avatar in the lower-left.

The copied values go into the plugin's commands, a user ID for the allowlist and a channel ID for enabling a guild channel:

```
/discord:access allow 184695080709324800
/discord:access group add 846209781206941736
```